**Q: I'm drafting my own release agent and want a model to borrow from. What areas of expertise does the example deployment orchestrator in plugin-dev claim?**

The deployment-orchestrator agent in `enterprise-devops`, the advanced sample plugin in the plugin-structure skill of Anthropic's plugin-dev plugin, lists five areas under its Expertise heading:

- **Deployment strategies**: blue-green, canary and rolling updates.
- **Dependency management**: service startup ordering and dependency injection.
- **Health monitoring**: service health checks and metric validation.
- **Rollback automation**: automatic rollback on failure detection.
- **Approval workflows**: multi-stage approval processes.

Each entry is a single bullet with a bold label and a short description. The list appears in the Markdown body of `agents/orchestration/deployment-orchestrator.md`, ahead of the description of the orchestration process.